**Only slow tools need error handling in a Claude async loop, surely? The quick ones answer instantly.**

Both kinds need it. In a Messages API loop for Claude's async tools, slow work runs in the background and reports afterward in a late result, while quick tools are answered right away. When a quick tool fails, or a slow tool can't start, answer that call with a `failed` result and keep looping. In Python, with `call` as the `tool_use` block:

```python
result = {
    "type": "tool_result",
    "tool_use_id": call.id,
    "content": "list_packages: the repository could not be read",
    "status": "failed",
}
```

An error that escapes and ends the loop costs two things: Claude's response, and any late results that the loop was about to send.